Starting from a verified library strategy, sharing a result by link and checking on running strategies are among the things a Claude user can do with a marketplace plugin for Hyperliquid perpetual futures. Its tool list has three entries named for the library, `keel_library_fork`, `keel_library_get` and `keel_library_list`, and it also contains `keel_live_monitor`, `keel_open_in_app` and `keel_share_create`. The plugin is Keel, whose listing adds that users start and stop strategies in the Keel web app.